Which permission level should she pick? A developer on a community-garden plot planner is setting up token-based access so that she can try one cURL request from a terminal: create an agent session that points at a soil-test spreadsheet in S3.

The request creates a Claude Managed Agents session (a beta feature) with the spreadsheet's path in `metadata`, the field that carries file references for a self-hosted sandbox. To get an access token for it, she sets up Workload Identity Federation, the mechanism through which a workload exchanges its identity token for a Claude API access token. The scope to use is `workspace:developer`, which is the default.

After the exchange, cURL reads the access token from `ANTHROPIC_AUTH_TOKEN`. She sets that variable only in the shell that runs the request, because it takes precedence over her federation settings.